**Stopping repeat permission prompts in the TypeScript Agent SDK**

To spare a user from approving the same tool again, the `canUseTool` permission callback can return proposed rule changes in the `updatedPermissions` field of its allow result. The effect can outlast the session: for Bash prompts, one proposal may target the `localSettings` destination, and returning it saves the rule in `.claude/settings.local.json`. These proposals reach the callback in the TypeScript Agent SDK's optional `suggestions` option, typed `PermissionUpdate[]`. Below, `userChoseAlways` is a flag the application defines:

```typescript
return {
  behavior: "allow",
  updatedPermissions: userChoseAlways ? options.suggestions : undefined
};
```